**Asking the Stripe plugin for Claude about best practices**

The Stripe plugin for Claude can be used through ordinary questions as well as through its commands. Its marketplace listing says that when a user implementing payment flows asks Claude about Stripe best practices, Claude will guide that user with Stripe's recommended CheckoutSessions API and modern payment methods.